**Does where a session runs decide its category in the new projects experience?** *I assumed the Claude Compliance API sorts purely by location.*

For the new projects experience, location makes no difference. Its sessions are remote sessions wherever they run, so their transcripts come from the remote session endpoints.

Claude Tag is another case where location alone would mislead you. Claude Tag sessions started in Slack are remote sessions. Remote sessions run in the cloud in Anthropic-managed environments, but Claude Tag sessions can also run on a self-hosted runner pool. Look for both kinds under the remote session endpoints, which serve Claude Enterprise data only and need a Compliance Access Key with the relevant scope.